**Feedback loop (AI-native SDLC playbook)**

A feedback loop, in Claude Academy's AI-native SDLC playbook, is a way for Claude to verify its own work during a coding session. The check can be a test suite, a build, or a screenshot diff. The playbook's rule is to always provide one, so that the session examines what it produced and repairs its own mistakes before an engineer looks at the result. Setting up the loop is the job of the engineer who runs the session.